**`askSideQuestion()` during a running turn**

`askSideQuestion()` asks a side question in a Claude Agent SDK for TypeScript session, and version 0.3.280 improved what it sees. Called while a turn is running, it now has that turn in view: the prompt, the replies and the tool results finished so far. Previously it saw only the last completed turn.